A reauthentication requirement that arrives before an MCP Task ends sends the Claude Managed Agents (beta) session idle with an error, and the script doesn't get the result. An MCP Task is a long-running MCP call in a session with async tools. On Claude Platform on AWS, the requirement occurs 6 hours after the last user event, so send a `user.message` before then; it doesn't reauthenticate a subagent's thread. On first-party Claude Managed Agents, it can occur once a session is several days old, so start long tasks in a new session.